A site reliability engineer does not want a small wobble in a metric treated like an emergency, and she does not want an agent improvising fixes when things get serious. Anthropic's AI-native SDLC playbook addresses both in its "closing the loop" play, which defines response tiers in version-controlled config. The tiers are measured in standard deviations (σ) over a rolling window. At 1σ the detection script only logs. At 2σ it invokes Claude read-only to diagnose. At 3σ Claude may act, though only by opening a PR into the review gate or triggering a pre-approved runbook. The example `bands.yaml` monitors CI test failure rate:

```yaml
metric: ci_test_failure_rate
baseline: rolling_30d
rules: western_electric
tiers:
  1sigma: { action: log }
  2sigma: { action: diagnose,
            tools: "Read,Grep,Bash(gh run view *)" }
  3sigma: { action: propose,
            routes: [pull_request, runbook:rollback-deploy] }
```